On the internal dashboard of a podcast editing service, a bucket turns green whenever its status is either `available` or `active`. Those two words mean different things, and neither means that data is flowing.

The statuses belong to customer-owned storage in Enterprise Frontier Safeguards (EFS, in beta), where a Claude workspace's Sealed Safety Data goes to your own Amazon S3 bucket. In the Admin API, `available` appears after the activate request passes all of Anthropic's checks, and it says that the bucket is ready to attach. `active` appears after a request that attaches the bucket to a workspace succeeds.

An attach doesn't take effect right away, and `active` doesn't show that it has. Reading the workspace back doesn't show it either. Provided no other workspace already writes to the bucket, the evidence is new objects under `slab/` or `safeguards-data/slab/`.